**Help desk case: AADSTS53000 after connecting Microsoft 365 to Claude**

A member connects a work account to Claude's Microsoft 365 connector and sees no error. She then asks Claude to find an email, and the request fails with AADSTS53000. Her laptop is compliant with the organization's device policy.

**Why did the connection look fine?** In Anthropic's testing, a Conditional Access device compliance policy in Microsoft Entra is evaluated against the device used to connect, but it doesn't stop anyone at the connect screen. Failure starts with the first tool call.

**Why is a compliant laptop rejected?** She connected from a browser profile that wasn't signed in to her organization. A device record is created only when the browser can prove the device to Entra, so her laptop was treated as not compliant.

**Would switching browsers be enough?** Not without reconnecting. After the initial sign-in, Claude's servers make every request. In testing, Entra evaluated those requests as coming from Anthropic's outbound IP addresses, identifying the member and carrying the device recorded when she connected. What she is using right now doesn't enter the check, and her most recent connection is the one that counts.

**Resolution.** She reconnects from a device that meets the policy, in a browser signed in to the organization.

**What the administrator should avoid.** Excluding the Claude applications from the policy removes the device check. Changing the policy to accept a compliant device *or* multi-factor authentication is no workaround either: in testing the MFA proof carried through the stored connection, so the policy can end up satisfied for every member.